A platform lead at a logistics company watches her team's AI coding bill climb as developers hand over more work, and she wants a way to organize her response. Anthropic's article "Manage costs and demonstrate ROI for Claude Code on Google Cloud," published on October 27, 2026 and inspired by a webinar with Google Cloud, gives her a framework of three levers. Control means creating guardrails that guide usage without over-restricting access or unintentionally blocking people. Track means granular oversight of where spend is happening, and where it will continue to go, before the bill arrives. Prove means identifying the value the organization gets from spending tokens and attributing exactly where that value comes from. The article describes the three levers as independent and applies them in the order control, track, prove to a Claude Code deployment on Google Cloud.